The discovery tools of the Sumo Logic plugin for Claude list what exists in a Sumo Logic environment so that targeted log queries can be built. There are three of them: `discovery___listPartitions` lists partitions, `discovery___listCustomFields` lists custom fields, and `discovery___listExtractionRules` lists field extraction rules. The plugin's Claude marketplace listing describes this discovery work as part of its Log Search capability.